Kenji, a patent attorney, has been using community skills on his own and now wants to roll them out to his colleagues. He asks which open source licenses are accepted by default in each case. The `cold-start-interview` skill of the `legal-builder-hub` plugin (anthropics/claude-for-legal) seeds the `licenses:` field of `allowlist.yaml` from the deployment context he chooses.

For Personal use, the list is `MIT`, `Apache-2.0`, `BSD-2-Clause`, `BSD-3-Clause`, `ISC` and `CC0-1.0`. For Firm-internal use, it is the same six plus `LGPL-2.1-only`, `LGPL-3.0-only` and `MPL-2.0`. The skill describes those additions as file-level copyleft, which it calls "fine when you're not distributing."

Choosing Firm-internal therefore gives Kenji nine seeded licenses. The `/legal-builder-hub:skill-installer` command refuses to fetch a skill whose license is not on the list.